Reading her first purchase agreement, a junior lawyer named Adaeze finds a sentence promising that an attached list names every important contract of the company being sold. The attachment is blank, and she wonders who fills it in and by what standard.

That sentence is a representation (a "rep"), and it is the reason the material-contract-schedule skill exists in the corporate-legal plugin of Anthropic's claude-for-legal repository. The skill describes the rep as "Schedule 3.X lists all Material Contracts." It builds that schedule from the diligence findings, showing which contracts are material under the agreement's definition, in the format the agreement requires. The skill does not draft the rep and does not decide the materiality definition. It populates the schedule that the rep references, using the definition already in the agreement.